An overnight report pipeline that sets a very high `max_tokens` on its batch requests has to bring that value down before moving to Claude Sonnet 5.6. Anything over the standard output limit returns an error on that model. The field is named `maxTokens` in Java and PHP and `MaxTokens` in C# and Go. On Claude Sonnet 5.5, the higher value was possible through a beta header that has no effect on Claude Sonnet 5.6, namely `output-300k-2026-03-24`.